The `budget_tokens` field sets the thinking budget for extended thinking, a deprecated Claude Platform feature, and it can be set only on the Messages API. Managed Agents offers no way to choose a budget, so the control there is effort, set on the agent's model. On Claude 4.5 models, Managed Agents turns on manual thinking itself with a fixed budget that cannot be changed, and on newer models it uses adaptive thinking.